**Claude Tag: two ways conversation content can be read**

Claude Tag, Claude working inside a team's Slack channels, gives admins no page of individual messages sent to Claude. Conversation content is still readable by two routes. The first is Slack itself, where anyone in a channel, including an admin, can read the threads Claude works in. The second is the Compliance API, through which an organization can read session transcripts, the records Anthropic keeps of each session. That second route requires the Enterprise plan with the Compliance API enabled.